A writer facing a document full of reviewer comments and tracked changes can go through them with Claude without leaving the file, using Claude for Word, a sidebar in Microsoft Word. The same sidebar fits an earlier stage too, when rough notes or an outline need to become a first draft in the team's template. Where claims should be traceable to their origin, it grounds the draft in material the user has connected. It also revises and restructures sections of the open document.